A three-person startup uses a single Claude credential for everything: the founders' laptops, the test runs and the live app. When usage jumped one week, Inès couldn't tell which activity caused it. She also realized that a leak from a laptop would force her to cut off paying customers too.

Separate Claude API keys for different purposes address both problems. Where possible, an organization should use one key for development, another for testing and another for production. Usage can then be correlated with each internal use case, so Inès could see whether testing or the live app drove the jump. If one key is compromised, she can quickly disable only that use case and limit the potential damage. A leaked development key could be shut off while the production key keeps serving customers.